`SDK/h/` is the headers folder in the project layout that the build errors guide of the partner-built Zoom plugin (anthropics/knowledge-work-plugins) expects for the Zoom Video SDK for Windows. Four headers sit directly in it: `zoom_video_sdk_api.h`, `zoom_video_sdk_interface.h`, `zoom_video_sdk_delegate_interface.h` and `zoom_sdk_raw_data_def.h`. A `helpers/` subfolder carries further `.h` files.

```
h/
├── zoom_video_sdk_api.h
├── zoom_video_sdk_interface.h
├── zoom_video_sdk_delegate_interface.h
├── zoom_sdk_raw_data_def.h
└── helpers/
    └── *.h
```